To see only your own mod's entries while a Claude Code session is running, leave the session in one terminal and follow its debug log in another, filtering on the mod's name. With a mod called `first-mod` and a log written through `--debug-file ./mod-debug.log`, new lines that mention the mod appear live once you run `tail -f ./mod-debug.log | grep first-mod`.